**Q: What kind of company is Sourcegraph, the one in Anthropic's Claude customer stories?**

Sourcegraph is a code intelligence company. It builds tools that help developers search, navigate and understand code across an entire codebase, and automate changes across large codebases. Anthropic's Claude Enterprise case study lists it as a small company in the software industry, located in North America. The study also describes Sourcegraph as focused on open-source sustainability and community engagement. That focus is the background to its use of Claude for feedback analysis: Sourcegraph had a diverse user base and needed an efficient way to process what those users said and to act on it.